**"Named export 'SeverityNumber' not found" at import time. We depend on `@opentelemetry/sdk-trace-node` and can't drop it this sprint. Quickest fix?**

Pin the exporter to an earlier release. In a TypeScript app that traces the Anthropic SDK, this error comes from a version conflict between two OpenTelemetry packages. Starting at version 0.300.0, `@opentelemetry/exporter-trace-otlp-http` needs a newer `@opentelemetry/api` than `@opentelemetry/sdk-trace-node` allows, so importing the exporter fails.

Since you're keeping `@opentelemetry/sdk-trace-node`, install an exporter below that version:

```bash
npm install @opentelemetry/exporter-trace-otlp-http@"<0.300"
```

Moving to the latest exporter later means replacing `@opentelemetry/sdk-trace-node` with `@opentelemetry/api`, `@opentelemetry/sdk-trace`, `@opentelemetry/context-async-hooks`, and `@opentelemetry/core`.